One shared `Anthropic::Client` serves every request in a real-estate listing app written in Ruby. Some of its tracing choices never change, while one value differs for each buyer's chat. The developer's workaround is to build a fresh client for every chat.

That is unnecessary, because the Anthropic Ruby SDK takes OpenTelemetry settings at two levels. Settings for a whole client go in the `open_telemetry:` argument of `Anthropic::Client.new`. Settings for a single call go in `request_options: {open_telemetry: {...}}` on a method such as `client.messages.create`.

```ruby
client = Anthropic::Client.new(open_telemetry: {tracer_provider: OpenTelemetry.tracer_provider, traces: {content_mode: :content}})

message = client.messages.create(
  model: "claude-opus-5-6",
  max_tokens: 1024,
  messages: [{role: "user", content: "Which listings have a garden?"}],
  request_options: {open_telemetry: {conversation_id: "conv_42"}}
)
```

In this example the tracer provider and content mode are set once on the client, and the conversation ID travels with the individual call.